**Q: I want people to set up their preferences in my Zoom App before a call starts and have them take effect once they're in the meeting. Is there a known way to structure that?**

There is a pre-meeting setup pattern for it in the Zoom Apps SDK reference of the partner-built Zoom plugin, in Anthropic's knowledge-work-plugins repository. It relies on the app's two instances, one in the main Zoom window (`inMainClient`) and one in the meeting (`inMeeting`):

1. The user configures settings in the main client instance, which stores them in state.
2. The meeting instance calls `connect()` and listens.
3. When `onConnect` fires, the meeting instance sends `postMessage('getSettings')`.
4. The main client instance receives that request through `onMessage` and replies with `postMessage(settings)`.
5. The meeting instance receives the settings through `onMessage` and applies them to the meeting.